**Fields of the Create Federation Rule 200 response**

The 200 response of Create Federation Rule (`POST /v1/organizations/federation_rules`, Claude API) describes the new rule binding an external OIDC identity to Anthropic. It contains 20 top-level fields:

- Identity: `id`, `type`, `name`, `description`
- Issuer and matching: `issuer_id`, `issuer_name`, `match`, `attributes`
- Minted tokens: `oauth_scope`, `target`, `token_lifetime_seconds`
- Workspaces: `applies_to_all_workspaces`, `workspace_id`, `workspace_ids`
- History: `created_at`, `created_by_actor_id`, `updated_at`, `updated_by_actor_id`, `archived_at`, `archived_by_actor_id`

`attributes` is not yet supported and is always null, and `workspace_id` is a legacy binding to which `workspace_ids` is preferred.